Halfway through a checkout redesign, Elena notices that her AI coding session has taken a wrong turn. She fires off corrections one after another: undo that, no, the other file, now fix the test. Twenty minutes later the work is messier than when she stepped in.

The Claude Code team at Anthropic handles this moment differently. As soon as something goes sideways, they switch back to plan mode and re-plan rather than course-correcting mid-stream. Plan mode is the Claude Code mode for working out an approach before implementation, and **Shift+Tab** cycles into it.

At the first sign of trouble, Elena would press Shift+Tab until she is in plan mode and rework the plan with Claude, using what the failed attempt revealed. Once the plan is refined, she switches to auto-accept edits and lets Claude execute.